A wedding-planning assistant lets Claude read venue websites and query the couple's guest-list function. Its developer notices that two different responses can end with a web lookup that never ran, and wonders whether one resume routine covers both.

On the Claude API, an unrun `server_tool_use` block (a call to a tool that Anthropic executes, such as `web_fetch`) can appear in either of two response types, and each is resumed differently:

- `stop_reason: "pause_turn"`: no client `tool_use` block is ever waiting. Re-send the assistant content as-is.
- `stop_reason: "tool_use"`: Claude wants your guest-list function run. Send the response back, followed by a new user message holding the client `tool_result` blocks.

Keep the same `tools` in both cases. If the request enables Resumable Messages, which are in beta, a `pause_turn` response is continued with its resumption token.